CIMD (Client ID Metadata Documents) is a client registration method for OAuth that the latest Model Context Protocol (MCP) spec supported as of April 22, 2026. Anthropic recommends it for MCP servers that require OAuth, because it gives users a fast first-time auth flow and far fewer surprise re-auth prompts. The capability is supported in the MCP SDKs, Claude.ai and Claude Code, and Anthropic says it is being broadly adopted across the industry.